# Briefing: the parties named in the beta Messages API

Several fields and types in the Claude platform's beta Messages API answer a question about who does something or whose resources are involved. This briefing gathers four such cases.

**Who writes the next message.** A request to `POST /v1/messages`, the Create a Message endpoint, carries a structured list of input messages with text and/or image content. The model generates the next message in that conversation.

**Who pays.** The type `BetaBillTo` records who is billed for a request, and its value is either `"self"` or `"user_profile"`. A separate object, `BetaBillingPolicy`, declares which organization is billed for the request.

**Who invoked a tool.** Browser tool use blocks, such as the ones for `close_tab` and `double_click`, may include a `caller` field of type `BetaToolUseCaller`. It tells apart two cases: a call the model made directly, and a call a server tool made on the model's behalf. The field is optional.

**Whose files are uploaded.** The input of the browser `file_upload` tool, `BetaBrowserFileUploadInput`, has two ways to name files. Entries in `paths` are locations on the browser executor's filesystem. Entries in `document_ids` refer to files that the harness has staged, and they serve deployments in which the browser executor cannot read the caller's filesystem. Each of the two is an optional array of strings that holds at least 1 item when given, and at least one of them is required.